An initial alignment of datasets from different systems can come from running PCA and then Harmony keyed on the system column:

```python
import scanpy.external as sce
sc.pp.pca(adata)
sce.pp.harmony_integrate(adata, key="system")
```

The resulting Harmony representation can be used as it is, or scVI can be trained on that corrected embedding. In `batch_correction_sysvi.md`, part of the bio-research plugin's scvi-tools skill, this route is listed as an alternative to the basic sysVI workflow under the name "Harmony + scVI".